The vital signs portion of the safety analysis plan in the clinical-trial-protocol skill, part of Anthropic's life-sciences repository, asks for three kinds of summary. Each time point gets a mean and a standard deviation (SD). Change from baseline is given as a mean change with a 95% confidence interval (CI). Outliers are reported as the frequency of values outside normal ranges, with systolic blood pressure (SBP) >180 mmHg and heart rate (HR) >120 bpm offered as example thresholds.